**Q: How do I bind a single key to a button in my Claude Code mod?**

Give the `Button` a `hotkey` prop. The value must be one digit or one lowercase letter. Inside your `ui.render` hook for the pane, where `count` is a variable in your module, it looks like this in JavaScript:

```javascript
const { Button } = $.ui.resolve(e)
return Button({
  key: 'add',
  label: 'Add one (a)',
  hotkey: 'a',
  onPress: async () => {
    count += 1
    $.ui.invalidate('ui.render')
  },
})
```

With the pane focused, pressing `a` presses the button, unless an `Input` has the focus and takes the character. Don't rely on the hotkey in the VS Code extension: hotkeys do nothing there, and the user clicks the button or presses Enter on it.